**The integrated program workbook**

Program planning documents are commonly written one at a time, and their authors then struggle to keep them consistent. Claude offers another route: it can generate the whole program design toolkit as a single Excel workbook with several sheets. Every sheet is usable as a tool by itself, and every sheet also connects to the others in one framework. The approach fits workforce reentry programs, apprenticeship pipelines and skills training for career changers, and it helps demonstrate impact to funders.

Integration is what produces the consistency. The logic model, which traces inputs through activities and outputs to outcomes, lines up with the evaluation plan. Resources match the planned activities, and the SWOT analysis drives strategic decisions. When one element is updated, the related sections remain coherent because they belong to the same framework.

Claude Academy's example for a tech workforce program shows the shape of such a workbook. Claude produced six interconnected sheets:

| Sheet | Title |
|---|---|
| 1 | Executive Dashboard |
| 2 | Program Design Template |
| 3 | Logic Model |
| 4 | SWOT Analysis Matrix |
| 5 | Evaluation Framework |
| 6 | Resource Planning |

The fifth sheet illustrates the level of detail. It held 12 indicators spanning process, outcome, impact and satisfaction measures. Each indicator listed its target, data source, collection method, frequency, responsible party and current status. Progress was recorded through data validation dropdowns offering On Track, Needs Attention or In Progress, and the status was color-coded.